A travel agency's itinerary generator stops working minutes after its admin accepted an updated permission request. The software vendor's logs show a 5xx server error at the end of that approval, followed by refused Claude requests for the agency. The vendor had assumed that a failed upgrade leaves the old link working.

In Linked billing (beta, Claude API), requests are billed to a customer's Claude organization through a connection to a user profile. A code exchange for a change of scopes, such as adding `offline_access` to `billing:attribution`, ends the earlier connection and makes a new one. If the exchange fails with a 5xx response, the earlier connection might have ended already. Requests billed to the customer are refused until a new exchange succeeds.

The vendor sends the agency to approve again with the new scopes. If that exchange returns `invalid_grant`, it unlinks the agency and has it link again.